Why does a long model response stop partway through in the tracing dashboard? Aaliyah, a QA engineer, suspects her collector is cutting it, but the shortening can happen before delivery. An Anthropic telemetry destination has a size limit that the Anthropic Terraform provider's `anthropic_beta_telemetry_destination` data source shows as `traces.max_content_bytes`. This read-only Number is the most bytes of content that one exported span can contain. The API shortens longer content to that size before it delivers the span. A value of `null` means only the API's maximum applies. The limit takes effect when `traces.content_mode` is `content`.

```hcl
data "anthropic_beta_telemetry_destination" "qa" {
  destination_id = "tdst_..."
}

output "content_limit" {
  value = data.anthropic_beta_telemetry_destination.qa.traces.max_content_bytes
}
```

She can compare that number with the length of the clipped text.